An organization owner in Claude for Government who wants to put a person on a different seat tier should go to the **Users** page. One who wants to create or edit a self-managed tier should go to the **Tiers** page instead. Neither job can be done where the per-tier seat counts are displayed, because that view, the **Seats** page, is read-only and serves only to show seats held and seats assigned.